**Walkthrough: `max_tokens` interrupts Claude while an export is reporting progress**

An export runs as an async tool call in a Claude API application. Partway through, the application sends a progress update, which is a late `tool_result` marked as running. It names the job, says the work continues, and includes only output not sent before:

```json
{
  "type": "tool_result",
  "tool_use_id": "toolu_01",
  "content": "Job 44: 3 of 8 tables exported so far. Skipped: audit_tmp",
  "status": "running"
}
```

Claude's response hits `max_tokens` in the middle of a tool call, and the application leaves it out of `messages`. The `user` message with the update is still at the end.

More output now arrives. It has to go in that same message, but a message allows a single result per call, so appending is not an option. The application replaces the block with one that combines both outputs and carries the newer result's `status`:

```json
{
  "type": "tool_result",
  "tool_use_id": "toolu_01",
  "content": "Job 44: 3 of 8 tables exported so far. Skipped: audit_tmp. Now 6 of 8 exported, still running.",
  "status": "running"
}
```

Writing only the new output would have erased the note about `audit_tmp`. The same merge applies if the new result is final, and "so far" can stay, since the API passes a late result's `status` to Claude. A result for a different call with no block in the message would just be added, and existing blocks such as a wait call's answer are left alone.

Suppose the user cancels before another request goes out. No response from Claude follows the update, so the `failed` result replaces it too, and it keeps the export output.